**Quickest route to a live MCP URL, according to the mcp-server-dev plugin**

A developer who wants a Model Context Protocol (MCP) server reachable at an `https://` address as soon as possible, on a free tier and without entering a credit card at the outset, is pointed to Cloudflare Workers by Anthropic's mcp-server-dev plugin. The plugin's `build-mcp-server` skill says that two commands deploy the server and calls this the fastest path from zero to a live URL. That guidance is in the reference `deploy-cloudflare-workers.md`, in the anthropics/claude-plugins-official repository.